**Q: My project's Claude API bill keeps growing. Can Claude Code help me find savings methodically?**

Run `/claude-api cost-optimize`, which Claude Code 2.1.247 added. It profiles an existing project's Claude API spend and then works through the cost levers one measured change at a time. The levers are caching, token hygiene, batch, effort and model choice.

```
/claude-api cost-optimize
```

That release also updated the `/claude-api` skill with coverage of the Admin API. The topics added are organization members, invites, workspaces, API keys, rate limit reports, workload identity federation and CMEK, so the same skill covers those administrative areas too.